**The constant k in Reciprocal Rank Fusion**

`k` is the constant in the Reciprocal Rank Fusion (RRF) formula, `RRF_score(d) = Σ(1 / (k + rank_i(d)))`, where it is added to a document's rank in each ranking system. According to Claude Academy's "Claude with Amazon Bedrock" course, which uses RRF to merge vector search and BM25 results for retrieval-augmented generation (RAG), `k` is typically 60. A value of 1 also works well when clearer results are wanted.